**Q: Lost track of whether I already ran the key commands for agent identity on self-hosted Claude Managed Agents. What are they, and can I just run them again?**

Check before you rerun anything. Repeating these steps can overwrite the key and publish another, and the MCP servers and gateways that check your servers' tokens then refuse them. The key is created at the top of the extracted archive:

```bash
mkdir -m 700 agent-identity
openssl genpkey -algorithm RSA -pkeyopt rsa_keygen_bits:2048 -out agent-identity/signing-key.pem
```

The export follows, with your own issuer URL:

```bash
CMA_AGENT_IDENTITY__ISSUER=https://agents.example.com \
CMA_AGENT_IDENTITY__KEY_FILE=./agent-identity/signing-key.pem \
  ./cma-server export-issuer -out issuer-files
```

It writes the public keys to `issuer-files/.well-known/`. Those two locations, `agent-identity/signing-key.pem` and `issuer-files/.well-known/`, are where an earlier run would have put its output.